`write:claude_code_managed_settings` is the Enterprise Admin API key scope for changes through the Claude Code Managed Settings API, which is in beta. It allows three sets of actions:

- **Application:** switch between organization-wide and by-group settings, and change the group order.
- **Group settings:** create, replace, and delete them.
- **Default settings:** set, replace, and clear them.

Every change is confined to the organization where the key was created.